Signature verification rejects every login token on a ski-rental reservation site, although the same verifier accepts tokens from the site's other login providers. Decoding the header of a token from a Claude account login shows `alg` set to `ES256`, and the verifier was left on its RS256 setting.

This is a known departure from the standard. OpenID Connect's default algorithm is RS256, but ID tokens from signing in with Claude, a Beta Service whose behavior can change, use ES256 by default. The developer can configure the verifier for ES256 or switch the app to RS256 in the Claude Console. Either way, the site should accept only the algorithm that the app is set to, except during a switch.

The signing keys come from the `jwks_uri` in the discovery document at `https://identity.anthropic.com/users/.well-known/openid-configuration`. The token header's `kid` and `alg` select the key.